**Design note: why a Claude Code curriculum is ordered by durability**

Anthropic's suggested curriculum for Claude Code groups features by durability, the length of time that a feature affects your interactions with Claude. The idea comes from the Description spectrum in Anthropic's AI fluency research, which is the range of options for shaping what Claude gives you. At its basic end, shaping happens in the moment and touches one response, as when you iterate, add context or upload a file. At its advanced end, shaping lives in configuration and touches every later response with less effort from you, as when you write a CLAUDE.md, set up a Project or schedule a workflow.

Claude Code's features fall into three levels, and each is paired with a Discernment check, a step for evaluating what Claude returned.

**Basic: one run.** Prompt clarity, file references and model selection belong here. Learners set one clear goal, let Claude make one agentic run, and then review. The check comes before the diff is accepted: ask Claude what it assumed.

**Middle: one repeatable capability.** Skills, slash commands and MCPs are taught as ways to shape a capability that gets reused. The check is to try that capability on a case it might get wrong.

**Lasting: every session in the repo.** CLAUDE.md, hooks and subagents shape all sessions in a repository. The check is an audit of the configuration, asking whether Claude uses it the way you expect.

The object of each check matches the reach of its level: first a single diff, then a capability, then the repo's configuration. The levels are a starting point, and a team should adapt the features and checks to what it actually uses.